On a Monday morning, Hana installs her own Claude Code plugin on a new machine, and its local tool program never comes up. After one fix it starts, but Claude Code and the program still fail to understand each other.

The program is a stdio Model Context Protocol (MCP) server, and the plugin-dev mcp-integration reference treats these as two separate problems. For a server that won't start, it advises checking that the command exists and is executable, verifying that file paths are correct, checking permissions, and reviewing the logs from `claude --debug`. For failed communication, it advises making sure the server uses stdin/stdout correctly, looking for stray `print` or `console.log` statements, and verifying the JSON-RPC format. Stray output matters because stdout carries the MCP protocol messages, while logs belong on stderr.